Plan for disk cleanup before putting an agent on a frequent timer in self-hosted Claude Managed Agents. Finished scheduled runs leave their sessions unarchived, and on Kubernetes each leftover session holds on to its own volume. With the 10 GiB default, running once an hour adds 240 GiB daily, and the total keeps climbing until those volumes are freed. The setting that changes the per-session size is `sandbox.workspace.size`.